**Our SDK repo has several `SKILL.md` files but no `plugin.json`. Can a Claude Code marketplace entry still expose them without us adding a manifest?**

It can, as a skill-bundle plugin. The anthropics/claude-plugins-official README covers this case: when a plugin's source repository ships skills (`SKILL.md` files) without a `.claude-plugin/plugin.json` manifest, the marketplace entry can declare the skills directly. The entry needs two things for that, `strict` set to `false` and an explicit `skills` array:

```json
"strict": false,
"skills": [
  "./skill-a",
  "./skill-b",
  "./skill-c"
]
```

Each path in the array is relative to the entry's `source.path` and points at a directory containing a `SKILL.md`. The underlying schema is covered under "Strict mode" in the marketplace documentation.